# Worked example: a chart and its numbers from one TypeScript tool

Suppose a weather tool, built with the `tool()` helper of the Claude Agent SDK for TypeScript, renders a temperature chart. Returning only the picture would leave Claude to extract values from an image. The `structuredContent` field solves this. It is an optional JSON object that sits on the result next to the `content` array, not inside it, and it carries raw values that Claude can read as exact fields.

In the handler below, `chartPngBuffer` is a `Buffer` holding the rendered PNG bytes:

```typescript
return {
  content: [
    {
      type: "image",
      data: chartPngBuffer.toString("base64"),
      mimeType: "image/png"
    }
  ],
  structuredContent: {
    series: "temperature_2m",
    unit: "fahrenheit",
    points: [62.1, 63.4, 65.0, 64.2]
  }
};
```

Claude receives two things from this call: the chart as an image, and the JSON object with the series name, the unit and the four data points.

Now imagine adding a text block to `content` with a caption such as "Afternoon readings". That caption would not reach Claude. When a TypeScript `tool()` handler succeeds and its `structuredContent` object is non-empty, the JSON takes the place of the result's text blocks, while image and resource blocks are still delivered. A caption that Claude must see belongs in a field of the JSON object.

The image block follows the `CallToolResult` type from the Model Context Protocol (MCP) specification, which is where the SDK's content block shapes come from. This example doesn't carry over directly to Python, because the Python `@tool` decorator does not forward `structuredContent`.